Dough quantities for a wholesale bakery's forty café orders are worked out by an agent. Its developer wants one general rule for the agent's tools plus a couple of exceptions, and wonders whether every tool must be listed separately.

Claude Managed Agents handles this with one `agent_toolset_20260401` entry in the agent's `tools` array. The entry has two parts: `default_config` holds the default settings, and `configs` is an array whose items pick out single tools by `name` and set `enabled`. In the TypeScript SDK:

```typescript
const agent = await client.beta.agents.create({
  name: "Order Planner",
  model: "claude-opus-5-6",
  tools: [{
    type: "agent_toolset_20260401",
    default_config: { enabled: true, permission_policy: { type: "auto" } },
    configs: [
      { name: "web_fetch", enabled: false },
      { name: "web_search", enabled: false },
    ],
  }],
});
```

Only the two web tools are named as exceptions. Because `auto` lets a call pause for approval, an unwatched run answers `deny` and never approves every paused call.